**Reconnecting failed MCP servers without clicking through a list**

*Three of my MCP servers dropped in Claude Code. Fastest way to retry them all?*

Run this:

```
/mcp reconnect all
```

It retries every server that failed or needs authentication. `/mcp` is the Claude Code command for managing MCP server connections and OAuth authentication. With no argument it opens an interactive list. Passing `reconnect`, `enable`, or `disable` with a server name or `all` changes connection state without opening that list. For a server named `my-server`:

```
/mcp disable my-server
```

In non-interactive mode (`-p`), `/mcp` with no argument prints a text summary of server status.